**What breaks if I unlink a GitHub account from our Claude organization?**

Features such as Code Review stop working on that account's repositories for your Claude organization. Scheduled tasks that a Claude agent identity runs on those repositories turn off as well. Members' own cloud scheduled tasks aren't switched off.

One thing needs handling beforehand. If your organization runs Claude Approvals on the account's repositories, turn Approvals off there first. Otherwise a required check can block merges. Owners on Team and Enterprise plans unlink accounts from **Organization settings > Git providers**, at claude.ai/admin-settings/source-control.